**`null` in a `multiagent_20261001` update**

`null` means "reset to default" when an update to a Claude Managed Agents agent (beta) keeps the `multiagent_20261001` type. The reset covers the setting or field and everything inside it, whatever was stored, whereas an omitted one keeps its value. Since `workflows` and `subagents` default to enabled, this update turns dynamic workflows on:

```json
{ "multiagent": { "type": "multiagent_20261001", "workflows": null } }
```

Turning either off takes `{"type": "disabled"}`, which holds until another update enables it. Amazon Bedrock doesn't offer the type.